**Making a tool's purpose clear from its signature**

The purpose of a Python function that Claude can call should be clear from what it is named, and the same goes for every parameter it accepts. A function called `get_weather` evidently fetches weather. A parameter called `date_format` on a function called `get_current_datetime` evidently controls how the current date and time appear. For developers writing tool functions for Claude with Google Cloud's Vertex AI, this guideline is stated as "use descriptive names", and it covers functions and parameters together.